Hearing that only two fields can change after creation might suggest that everything else about a Claude Managed Agents (beta) session is frozen. The limit is narrower: it covers agent configuration, where `tools` and `mcp_servers` are the changeable pair. A session's label, its attached metadata and its spending cap are a separate matter with their own update paths. In the API these are the `title`, `metadata` and `budget` fields of the session.